Exploratory analysis often spans several databases, and Anthropic's Claude Science handles it by loading broader Python toolkits as skills. A quick one-liner lookup, such as a fast BLAST, a reference genome download, enrichment, or gene info, points to `gget`, which reaches 20+ databases (Ensembl, UniProt, NCBI, ARCHS4, Enrichr, OpenTargets, PDB, AlphaFold, BLAST). ID mapping or pathway analysis across many providers through a single interface points to `bioservices`, whose 40+ services include UniProt, ChEMBL, PubChem, Reactome, QuickGO, KEGG, Ensembl, BioMart, and more.